Preview environments for a job-board search assistant are created by a script that reuses the Git branch name as a label for each environment's Claude API access. It works for `hotfix-12` and fails for `Salary_Filter v2`.

The label is the `name` field in Workload Identity Federation, the feature that exchanges an identity provider's JWT for a short-lived Anthropic access token. Issuers, federation rules and service accounts share one constraint: `name` must be 1 to 255 characters long and match this pattern.

```text
^[a-z0-9-]+$
```

Lowercase letters, digits and hyphens are the only permitted characters. `Salary_Filter v2` fails three ways, with uppercase letters, an underscore and a space. The script can lowercase the branch name, replace every other character with a hyphen and cap the length at 255, which gives `salary-filter-v2`.